# Review notes on a cost-search plan for a Claude migration

The plan under review searches a grid of Claude model tiers and effort levels for the cheapest cell that clears a quality floor on the team's eval. The incumbent is the passing leader, and c* is its cost.

**Plan: "The floor is the baseline mean, computed when the runs finish."**
Register the floor ahead of round 1 with a rationale, for instance the baseline's best repeat. A single run landing at or just below the mean could as easily be under baseline as equal to it, which is why one measured migration placed its floor above the mean.

**Plan: "Cell costs come from our rough expectations."**
Use measurements. Early projections in one measured program were about 2× optimistic, and low estimates leave too many cells unpruned.

**Plan: "Where measured, apply the incumbent's token counts to every candidate."**
Multiply each tier's token prices by a token profile measured at the candidate's own effort. A higher-effort profile overstates a low-effort cell by about the effort ratio. In a measured case the error was 2.8×, and correcting it flipped the candidate to cheaper than the incumbent.

**Plan: "After a tier passes, never revisit the tier below at higher effort."**
Allow overlap probes. Following a fail and then a pass on tier k, tier k-1 cells projected under c* remain eligible. The walk forks nowhere else.

**Plan: "The walk only moves down and right."**
Add the one upward move. When the top row's low-effort cell fails and its passing cells price near the frontier tier held above the grid, run that tier's low-effort cell, projected effort-matched. Nothing else recovers a tier that the cost-plausibility screen wrongly left out.